**Comparison: Airwallex Plugin Tools Grouped by Verb**

The Airwallex plugin for Claude publishes its tool names in the Claude marketplace, and each name opens with a verb. Sorting by that verb separates the tools whose names describe making something from those whose names describe looking something up.

| Area | Names beginning with `create_` or `activate_` | Names beginning with `get_` or `list_` |
|---|---|---|
| Billing | `create_billing_coupon`, `create_billing_customer`, `create_billing_invoice`, `create_billing_meter`, `create_billing_price`, `create_billing_product`, `create_billing_subscription` | `list_billing_coupons`, `list_billing_customers` |
| Beneficiaries | `create_beneficiary` | `get_beneficiary_schema`, `list_beneficiaries` |
| Accounts and currency | | `get_account_balances`, `get_account_details`, `list_balance_history`, `get_fx_rate` |
| Cards and payment links | `create_card`, `create_cardholder`, `activate_card`, `create_payment_link` | |

Billing has the longest run of creation tools in the table, with seven names that cover coupons, customers, invoices, meters, prices, products and subscriptions. Coupons and customers each appear in both columns, once for creating and once for listing.

Beneficiaries, meaning the recipients of payments, lean the other way. One tool name refers to creating a beneficiary, while two refer to retrieval: a schema and a list of beneficiaries.

The four account and currency names in the table are all lookups. They refer to balances, account details, balance history and an FX (foreign exchange) rate.

Cards show a distinction that the other rows lack. The Airwallex plugin lists the cardholder and the card as separate things to create, and it gives activation its own tool in `activate_card`. The `create_payment_link` tool is the only name in the table that refers to payment links.